**Fallbacks when the API provider has no server-side support**

Not every API provider supports server-side fallbacks. For C# applications working with a provider that lacks them, the Anthropic SDK offers an alternative that runs on the client side, in the form of middleware. Users of the Anthropic.Aws package received it on 2026-06-09, when version 0.5.0 was published. The feature is known as the client-side fallbacks middleware.